Knowing where to start the week is easier with a short, ranked list of priorities that explains why each one is there. Claude produces such a list as part of a one-page brief drawn from a business's connected tools. Having it ready every Monday morning depends on one condition: the user has to put the brief on a schedule. The skill responsible is /monday-brief in the Claude for Small Business plugin.